Waiting for an SDK update is unnecessary when a Claude model name or beta header is missing from the installed Anthropic Java SDK. Types such as `Model` and `AnthropicBeta` are open classes rather than closed `enum` types, so any string can become a value through their `of(String)` factory method.

```java
AnthropicBeta beta = AnthropicBeta.of("some-new-beta-2026-01-01");
Model model = Model.of("some-new-model");
```

This route is meant primarily as a bridge until an SDK release includes the value as a constant.